The Usage and Cost Analytics API is exposed in the Anthropic SDKs as `client.beta.organization.analytics.usage` and `client.beta.organization.analytics.cost`. It serves both kinds of organization, Claude Console and Claude Enterprise. The Claude Enterprise Analytics API also sits under the `.analytics` accessor, but the two are separate APIs that only share that accessor.